**What does each of these three filter entries actually match?**

`example.com`, `docs.example.com`, `example.com/blog`. Claude API web tools, quick rundown please.

The more specific the entry in `allowed_domains` or `blocked_domains`, the narrower its reach.

- `example.com` covers the domain and, automatically, its subdomains, `docs.example.com` among them.
- `docs.example.com` covers that subdomain alone. Neither `example.com` nor `api.example.com` is included.
- `example.com/blog` matches anything after that path, such as `example.com/blog/post-1`, but only for web search.

The third entry is where the two tools diverge. Web fetch compares just the domain, so an entry that contains a path never matches a URL that web fetch requests. For a web fetch tool, write entries as bare domains or subdomains, like the first two.